**Retrying the workspace download in Claude Desktop on 3P**

The **Retry** button on the **Couldn't download Claude's workspace** message in Claude Desktop on third-party (3P) starts a new attempt to fetch the VM workspace bundle from `downloads.claude.ai`. Starting a task or opening one has the same effect. When the earlier attempt was merely interrupted, another attempt is all that is needed. A restart of the app also triggers the download, on two conditions: the Claude tab is on, and `disableAutoUpdates` is not set to `true`.